At a ski resort, an agent can close a lift through the resort's own function, and a supervisor must agree first. The prototype closed the lift, then reported the supervisor's choice afterward.

For a custom tool call in Claude Managed Agents (beta) whose `agent.custom_tool_use` event has `evaluated_permission` `ask`, the decision goes first. In Python, with `allowed` holding the supervisor's answer:

```python
client.beta.sessions.events.send(
    session_id,
    events=[{
        "type": "user.tool_confirmation",
        "tool_use_id": event.id,
        "result": "allow" if allowed else "deny",
    }],
)
if allowed:
    result = call_tool(event.name, event.input)
    client.beta.sessions.events.send(
        session_id,
        events=[{
            "type": "user.custom_tool_result",
            "custom_tool_use_id": event.id,
            "content": [{"type": "text", "text": result}],
        }],
    )
```

`call_tool` is the resort's own function, and it runs only after approval. A denied call gets the confirmation and the tool never runs. Both events carry `event.id`, under different keys: `tool_use_id` for the decision and `custom_tool_use_id` for the result.